A tabletop-game narrator keeps an agent running through an evening-long session, billed to the game shop that hosts it. The developer copies the shop's credential into the sandbox once at launch, and the story breaks off partway through.

A Linked billing customer's access token (Claude Platform OAuth, in beta) lasts at most 1 hour, so one copy isn't enough. The back end should write the token to `credentials/customer.json` in the sandbox's configuration directory before the agent starts, then write it again right after each refresh. Promptness counts, because the earlier access token stops working within a few minutes of a refresh.

The session doesn't have to be interrupted for this. The Anthropic SDK picks up each new token from the file without a restart.